**Most frequent use versus most expensive use**

A legal operations lead suspects that his team opens Claude constantly for quick email rewrites while the real money goes to a smaller number of long contract reviews. He has no way to put frequency and cost next to each other.

The Workstreams section of a smart report gives that comparison. Smart reports are the Claude Enterprise feature that analyzes a team's Claude usage, and workstreams are the groups of work into which Claude sorts a sample of transcripts. The section shows what the group used Claude for most in two ways, by sessions and by spend, side by side. If a workstream ranks high on spend but low on sessions, he can click it to open its sessions ranked by cost. Smart reports must be turned on in the organization's settings first.